**Uh oh. I tweaked `RoleDigest`, and the stack that deployed predates this bucket. Can I just rerun with the right value?**

Read `BucketName` on that stack's **Outputs** tab in the AWS CloudFormation console before you run anything. For Enterprise Frontier Safeguards (beta) storage on Amazon S3, a successful stack whose **Created time** is older than your first deploy for this bucket falls into one of two cases.

**It shows this bucket.** Your deploy changed a stack that belongs to another bucket. Run no further commands, and contact your Anthropic account team at once.

**It shows another bucket.** Leave that stack alone, and run the command from the Claude Console dialog for the bucket you are setting up.